**Could you show the Python branch for a reply that's only text while background work may be pending?** *First project with async tools on the Claude Messages API.*

Anthropic's async tool loop tutorial handles it inside its `while True` loop, where `calls` is the list of `tool_use` blocks in the response:

```python
MAX_IDLE_SECONDS = 1800

if not calls:
    add_response(response.content)
    late_results = take_finished(MAX_IDLE_SECONDS)
    if not late_results:
        return
    add_results(late_results)
    continue
```

`add_response` stores Claude's reply first. `take_finished` then waits up to the given number of seconds for a running call to finish and returns the final results that are ready. An empty list means that nothing was running or nothing finished in time, so the function returns. Otherwise `add_results` stores those late results, and `continue` sends the next request.